**If the agent edits a memory file inside my self-hosted container during a Claude Managed Agents session, does that edit exist only on my disk?**

No, the change syncs back to Anthropic. A memory store attached to the session is stored by Anthropic even when the environment is `self_hosted`. Its contents are copied into your sandbox for the session, the agent works with that copy, and memory changes are synced back.

Skills start out the same way: Anthropic stores the agent's skills and they are copied into your sandbox for the session. Treat the skill and memory files you see in the container as session copies of data that Anthropic holds. Self-hosting moves tool execution (bash, file operations, code) to your infrastructure, and it leaves the storage of skills and memory stores with Anthropic.